# Questions When Building a Research Agent with the Python Agent SDK

**How can a search be kept to certain sites, or away from them?**

The built-in `WebSearch` tool in the Claude Agent SDK for Python takes a `query` string and two optional lists of strings. With `allowed_domains`, only results from those domains are included. With `blocked_domains`, results from those domains are never included.

```python
{"query": "vector index benchmarks", "blocked_domains": ["example.net"]}
```

**Can `WebFetch` skip the beginning of a page?**

Yes. Besides `url` (what to fetch) and `prompt` (what to run on the fetched content), `WebFetch` accepts an optional integer `offset` that skips that many characters from the start of the page. You need Python Agent SDK 0.2.164 or later to use it.

**Will the agent have task-tracking tools for its research plan?**

That depends on the model. Claude Opus 4.7, Claude Sonnet 4.6, Claude Haiku 4.5, and earlier models have task tracking by default. On all other models, unrecognized model IDs among them, `TodoWrite`, `TaskCreate`, `TaskGet`, `TaskUpdate`, and `TaskList` are unavailable until you opt in. This default applies from Claude Code v2.1.268, which the TypeScript Agent SDK bundles starting at v0.3.268.

**Why does a `TaskCreate` result sometimes lack a description?**

The `task.description` key is optional and needs Python Agent SDK 0.2.177 or later. If you set the `cli_path` option, use Claude Code v2.1.317 or later as well. To show a new task's description, read `task.description` first, and when it is absent take the description from the streamed `tool_use` input, the arguments of the tool call itself.